# Troubleshooting: Web Fetch is missing or every fetch fails

This entry covers Web Fetch, the URL-retrieval tool in Claude Desktop on third-party (3P). The first four symptoms assume that an entry in `managedMcpServers` routes Web Fetch to your own MCP tool through `replacesBuiltinTools`.

**The tool has disappeared.** Look for two or more entries that name `WebFetch` in `replacesBuiltinTools`, or a value that can't be read; either turns Web Fetch off. If only one person is affected, the server's connector may be switched off in that user's app. Also check the server entry's `toolPolicy`, where `"blocked"` for your tool disables Web Fetch.

**Fetches fail intermittently.** A fetch fails whenever the server isn't connected. In this case, as with duplicate entries, unreadable values and a disabled connector, Web Fetch won't fall back to requesting the page itself.

**Every fetch fails after a site rule was added.** Once a deny or ask rule names a site, such as `WebFetch(domain:example.com)`, your tool has to report the page's final address as `destination_url` in its structured content.

**Prompts appear, or a hook never fires.** The `WebFetch` entry in `builtinToolPolicy`, each user's own Web Fetch setting, and Claude Code permission rules and hooks for `WebFetch` remain in force, and `"ask"` in `toolPolicy` also produces a prompt. Claude Code runs no hook under your tool's name, so attach hooks to `WebFetch`.

**Claude Code's Web Fetch refuses in Code sessions while tasks work.** Before fetching, that tool checks the domain against Anthropic's blocklist at `api.anthropic.com` and refuses if the check can't complete; tasks make no such check. If devices can't reach that host, or you don't want fetched hostnames sent to it, set `skipWebFetchPreflight` to `true` on Claude Desktop 1.37937.0 or later.